Mei-Ling, a site reliability engineer, wants to watch an agent session from her terminal during an incident drill. She started writing a script to compute an AWS request signature by hand, then wondered whether curl could do the signing for her.

It can. Anthropic's example request for the beta Stream Events endpoint, which streams a Claude Managed Agents session's events on Amazon Bedrock, authenticates with AWS Signature Version 4 (SigV4), and curl handles this with one option:

```bash
--aws-sigv4 "aws:amz:$AWS_REGION:bedrock"
```

The string names the region through `$AWS_REGION` and the service as `bedrock`. The example uses the same `$AWS_REGION` variable in the hostname, `bedrock.$AWS_REGION.amazonaws.com`. Mei-Ling drops her script, adds this option to her curl command, and supplies her AWS access key ID and secret access key with `--user`.